**Q: To rearrange line keys on a Zoom Phone device, I figure there's a separate URL for each key that I update one at a time. True?**

Not under the Device Line Keys tag. In the Phone API reference of the partner-built Zoom plugin in Anthropic's knowledge-work-plugins repository, that tag has only two operations, and both use one path identified by the device's ID:

```
GET   /phone/devices/{deviceId}/line_keys
PATCH /phone/devices/{deviceId}/line_keys
```

GET returns the device's line keys information, with the operation ID `listDeviceLineKeySetting`. PATCH is a batch update of device line key positions, with the operation ID `batchUpdateDeviceLineKeySetting`. Neither path has a parameter for an individual key.